An aquarium's visitor-guide app runs on Claude Models on Google Cloud (Anthropic managed). Its developer wants request traces in the team's monitoring tool and a panel showing throughput ceilings. The Admin API covers both on that platform. The telemetry destinations API sends OpenTelemetry traces to an observability platform, and two Rate Limits API endpoints read limits:

- `GET /v1/organizations/rate_limits`
- `GET /v1/organizations/workspaces/{workspace_id}/rate_limits`

Only these reading endpoints are listed from the Rate Limits API, so the panel should display limits rather than set them.

Also callable are workspaces (create, get, list, update, archive), external keys for customer-managed encryption keys (CMEK), the beta Usage and Cost Analytics API, and the legacy usage endpoint `/v1/organizations/usage_report/messages`. Send requests to the organization-level base URL with the platform's credentials.